A chief technology officer at a mid-sized logistics firm has two requests on her desk. Her developers want to call an AI model from their own software, and her operations staff want ready-made tools they can simply open. The company already runs on Amazon Web Services, and she wants to know which routes exist there.

Anthropic's "Claude on AWS" page lays out three. Claude Platform on AWS is an API option, meaning software calls Claude programmatically, and it provides the complete Claude Platform on AWS. Claude on Amazon Bedrock is the second API option, offering frontier models inside the AWS security boundary. Claude Enterprise in AWS Marketplace is the Apps option, putting Claude in employees' hands with billing through AWS. Her developers would choose between the two API routes, while the staff request maps to Claude Enterprise in AWS Marketplace.